**A `400` after asking for two levels of memories**

A browser for a Claude Managed Agents memory store (beta) tries to load two directory levels at once by passing `2`, and the list request comes back with a `400` error. Listing supports just two extents below the `path_prefix` directory. Sending `1` yields the immediate children, while sending `0` or leaving the parameter out yields everything in the subtree. The parameter that rejects all other numbers is `depth`.